**Q: Okay, so I get that LSEG's `/research-equity` command covers the company's own numbers, but does it say anything at all about the wider economy? I'd hate to read a stock note with no sense of the backdrop.**

It does. Step 6 of the `/research-equity` workflow in the LSEG Financial Analytics Plugin is devoted to macro context. The command calls the tool `qa_macroeconomic` for three indicators: GDP (gross domestic product), CPI (the consumer price index) and the policy rate. These are requested for the company's primary market. Claude is then told to summarize whether the economic environment is a tailwind or a headwind for the company's sector. The final report presents this as the macro backdrop.